Language support in the `claude-api` skill spans eight entries. Python, TypeScript, C#, Go, Java, PHP and Ruby are each covered for the Messages API SDK, the tool runner (beta) and Claude Managed Agents (beta). cURL, the eighth, is covered for the Messages API and Managed Agents (beta), and the tool runner is not applicable to it. The skill is an open-source Agent Skill that gives Claude reference material for building with the Claude API.